**`structuredContent` on the `toolresult` event**

`structuredContent` is the typed JSON payload slot of an MCP tool result, and an MCP App widget in Claude receives it through the `toolresult` event. The `@modelcontextprotocol/ext-apps` TypeScript SDK types it as `Record<string, unknown>`, so the widget should cast it to the shape that its own server returns. This example covers a shopping cart server that returns the items along with a `createdAt` timestamp and a `seq` counter:

```ts
type CartResult = { items?: string[]; createdAt?: number; seq?: number };

app.addEventListener("toolresult", (params) => {
  const sc = params.structuredContent as CartResult | undefined;
  if (sc?.items) items = sc.items;
});
```